`.claude-plugin/plugin.json` is the required path of a Claude Code plugin's manifest, the JSON file that configures the plugin. The file sits in a directory named `.claude-plugin/`, and that directory sits at the plugin root. The manifest reference in the plugin-dev plugin's plugin-structure skill, part of Anthropic's `claude-plugins-official` repository, makes this placement mandatory and states that Claude Code will not recognize plugins without this file in the correct location.

```
.claude-plugin/plugin.json
```